For a class on persistence, a business school lecturer wants an example of a software founder whose role models come from outside technology.

Kostiantyn Vlasenko, creator of the iOS stress management app Respiro, fits. In the May 1, 2026 Claude Code Day Zero Questionnaire™, a list of questions that Anthropic puts to the founders it profiles, he was asked who or what inspires him. He named LeBron James for his discipline, consistency and long-term mindset, and said James built one of the all-time greatest careers through relentless focus and execution without relying on talent alone.

He also named Warren Buffett, from a very different field, for what he called the same core traits: patience, consistency and clarity of thinking over decades. Vlasenko said he admires people who achieve greatness by staying consistent for a very long time rather than by luck.